A senior backend developer has tried several tools that write code for him, was unimpressed, and asks whether any doubtful team has changed its mind. Vanta's engineering team says it did.

Vanta, a trust management platform company, reported dramatic improvements in developer productivity from using Claude 3.7 Sonnet with Cursor. This was separate from its core remediation feature for customers. "Our team had previously tried alternatives and remained skeptical of code generation tools," said Iccha Sethi, VP of Engineering at Vanta. Sethi attributed the change to the quality of the output: "The high-quality code produced by Claude 3.7 Sonnet has built genuine trust among our engineers in AI coding tools, showing these solutions are truly effective." Vanta's Claude case study also reports 113% growth in internal developer adoption of AI tools in 2 months.